Steering the summary with your own guidance becomes possible when you leave the thread, and that is one recovery route after threshold compaction (beta) writes nothing on a Claude API message thread. Threads reject `instructions` on the `compact_20260112` edit, while the full conversation sent without `thread` accepts it. You can also author the summary yourself, except during a running async tool call, or repeat the request with the same `previous_message_id` if it was a continue request. Repeating might fail again, for instance with `tools` present, and is the least preferred choice after a `"refusal"`. All three apply when the `compaction` block's `content` is `null`.